Before any traffic arrives, a developer at a gym franchise wants to design the activity log that managers will read when Claude searches customer accounts through an outside server. She needs to know what one such action looks like on the wire.

Inference hooks (Claude Enterprise only) send it to her AI security server as a `tool_use` block inside a tool call frame. For a tool on an MCP server, an example block is:

```json
{
  "type": "tool_use",
  "id": "toolu_01GhIjKlMnOpQrStUvWxYzAb",
  "tool_name": "crm_search",
  "input": {
    "query": "accounts renewing in Q4"
  },
  "tool_info": {
    "type": "third_party",
    "toolset_name": "crm",
    "origin": "https://mcp.crm.example.com",
    "verified_origin": true
  }
}
```

Her columns follow from it. `tool_name` names the tool, `input` holds the arguments the model passed, and `id` is what the matching tool result references. `tool_info` says who provides the tool: here a third-party server whose address is confirmed, since `verified_origin` is `true`.